For its live chat, a genealogy site streams every answer, and its C# developer copied that code to continue long family-history narratives that stopped early in a bulk job. The copy sends only the most recent fragment back.

Both habits break the rules for resuming in a Message Batch on the Claude API with Resumable Messages (beta header `resumption-2026-10-08`). The resuming request must not be streamed, because batches don't support streaming. It carries the token from the paused result:

```json
"resumption": { "type": "enabled", "token": "Er0BCkYIBxgC..." }
```

Claude Opus 5.6 needs its earlier output to continue, so the request ends with exactly one `assistant` message holding the `content` blocks from every response in the turn. In the C# and Go SDKs that field is `Content`. If no block is complete yet, the developer adds no `assistant` message at all.